**Q: I'd love to just poke at my Node MCP server by hand before writing any test code. Is there something with a UI for that?**

There is: the MCP Inspector, published as `@modelcontextprotocol/inspector`. Run it with `npx`, followed by the command that starts your built server:

```bash
npx @modelcontextprotocol/inspector node dist/index.js
```

That opens an interactive UI for exploring the server manually. The Node/TypeScript SDK v2 guide in Anthropic's mcp-builder skill lists the Inspector for manual exploration. For checks after every change, the same guide recommends a self-check script that calls the server's tools and exits non-zero on any failure.